**What `helm list` tells you about a tunnel stack**

`helm list`, run with `-n mcp-tunnel`, shows the chart version of a Claude Enterprise MCP tunnel stack:

```bash
helm list -n mcp-tunnel
```

It applies to installs that were made with `helm`. The version that it shows doubles as the release identifier, since Anthropic lists each release of the tunnel stack under its chart version. A chart version of `3.0.0`, for example, points to release 3.0.0.